**One of my MCP tools sits silent for a long while before it answers, and Claude Code's idle timeout aborts it. Can I protect just that server?**

Give that server a `timeout` of at least 1000 milliseconds in `.mcp.json`. Starting with Claude Code v2.1.203, a per-server `timeout` does two jobs: it overrides `MCP_TOOL_TIMEOUT` for that server, and it sets the minimum idle window for the server's tool calls. As a result, `CLAUDE_CODE_MCP_TOOL_IDLE_TIMEOUT` never aborts those calls sooner than the `timeout` you chose.

For example, a per-server `timeout` of 600000 means the idle timeout can't end that server's tool calls in under ten minutes. Versions before v2.1.203 don't have this floor, and a per-server value below 1000 is ignored.